Most claims reaching a warranty-processing system are routine, such as a cracked case with a receipt attached. A few involve conflicting dates or unusual terms. The developer runs everything through an expensive Claude model just to get those few right.

Mostly routine cases with a few hard ones suit the advisor tool on the Claude API. A cheaper model acts as the driver, handling the work, and consults the advisor on the hard cases.

The arrangement leans on having a cheap signal to gate the consult, something inexpensive that indicates when advice is needed. In this system, a mismatch between purchase date and claim date might serve. Watch out when no such signal exists, because the driver is then left to spot the hard cases itself. As a multi-model design, this is a tradeoff to validate against an eval.